**Design note: the workflow assessment form from the Claude Academy example**

Asked in Claude.ai for a nonprofit workflow planning template, Claude built an artifact in the shape of a multi-step form, the Nonprofit Workflow Improvement Assessment. This note records how that example was structured and what to put into such a form.

*Structure.* The form ran to 10 sections. It began with identification, current state and challenges, continued through inputs/outputs, constraints, technical details, decision points and metrics, and finished with additional context and review.

*Interaction.* Back and continue buttons handled navigation between sections, while a progress bar with a percentage showed how far the user had come. Conditional inputs meant that a text field appeared when its checkbox was selected.

*Output.* The final section assembled the entered details into a formatted request. An export function let the user copy or download that prompt, ready to give to Claude for workflow improvement recommendations.

*Content.* Since the exported prompt carries what the user typed, the answers should reach past time savings. Four other kinds of trouble are worth recording: quality that suffers, such as errors in manual data entry; knowledge trapped in one person who alone knows the task; scaling that fails, such as a process that handles 50 clients but breaks at 100; and stress peaks, such as the rush right before board meetings. Insights of this kind lead to better solutions than a description of speed alone.